# Stating the terms under which a skill is shared

An author who wants to record the legal terms of an Agent Skill can do it in one short frontmatter line. If the skill uses a named license, the line gives that name, as in `license: Apache-2.0`. If the full terms live in a file shipped inside the skill, the line names that file, as in `license: Proprietary. LICENSE.txt has complete terms`. Brevity is recommended in both cases, and a skill may omit the line entirely. In the Agent Skills format this is the optional `license` field of `SKILL.md`.